Amara keeps her company's internal catalog of the add-ons that staff use with Claude. Each entry needs the exact names of the tools that the add-on gives an agent, and a colleague in billing has just asked her to add a new entry.

The request is for the Paddle plugin on the Claude marketplace, which works through the Paddle MCP server, a remote, hosted server that an agent connects to over HTTPS. Under the heading "Tools," the listing shows four names:

```
execute
report_missing_tool
search
show_metrics_chart
```

Amara copies them exactly, with the underscores in `report_missing_tool` and `show_metrics_chart`. She notes a count of four tools: `execute`, `report_missing_tool`, `search` and `show_metrics_chart`. For the purpose field, she uses the listing's own description, which says that the plugin reads Paddle account data and takes actions across pricing, billing, and integration workflows.